**Q: If GitHub is unreachable one morning, won't the `daily-brief/` Managed Agents quickstart just tell me nothing happened?**

No. Its run steps are written to fail well unattended, and a source that could not be read is reported as unreadable rather than as a quiet day.

This Claude Managed Agents app, from Anthropic's claude-quickstarts repository, posts a weekday brief to Slack from Slack channels and GitHub pull requests. Its other safeguards:

- It keeps a bookmark per source instead of asking for "the last 24 hours".
- A ledger guards against repeats.
- The agent re-reads a read-only preferences store on every run.
- The Slack token is a vault credential that the sandbox never sees.